Deciding how AI figures in creative work calls for words that name the options. Claude Academy supplies such a vocabulary in "AI Fluency for Creative Work", where five role names serve the purpose: No AI, Consultant, Tool Builder, Co-Creator and Medium. A separate Diligence profile belongs to every one of these roles, which the lesson "AI roles as Delegation outcomes" lists among its key takeaways.